**How to invite someone to a Claude artifact by email**

Email invitations are in beta on the Pro, Max, Ultra, Team, and Enterprise plans of Claude. An invitation works only for the person it names, unlike the "Anyone with the link" setting. The invitee signs in to Claude with the invited address and opens the artifact at the access level you picked.

*Check two things first*

- The invitee needs a Claude account under the address you invite, and must create one before opening the artifact if none exists. Claude won't tell you whether they have an account.
- Some artifacts can't be shared by invitation: those that connect to other websites, and those with an uploaded file that is still being checked or didn't pass the check. The "Share" menu says so when this applies.

*Send it*

1. Open the artifact and click "Share."
2. Type the email address in the field at the top of the menu. It is labeled **Add people**, or **Invite people by email** on Pro, Max, and Ultra.
3. Select the Invite option that shows the address.
4. Under **Their access**, choose "Viewer," "Commenter," or "Editor."
5. Click "Invite."

On Team and Enterprise, an address that belongs to someone in your own organization adds that person to the artifact directly, and no invitation goes out.

*Afterward*

Invitees are listed in the Share menu under **Invited from outside your organization**, where pending invitations show when they expire. Change a person's access or remove them there. Removal takes effect right away.

If the email never arrived because the person had no Claude account yet, have them create one with that address, then remove the invitation and invite them again.